The path `./gcp-key.json` works fine in the shell of a developer who builds a surf school's conditions-briefing agent, but the containerized server can't find any file there.

The container has its own view of paths, so the Docker Compose stack of self-hosted Claude Managed Agents needs the credential file mounted. Put the file beside `docker-compose.yml`, then add a line to the `x-server-mounts` list in `docker-compose.yml`:

```yaml
- ./gcp-key.json:/etc/cma-server/gcp-key.json:ro
```

What follows the first colon, `/etc/cma-server/gcp-key.json`, is where the file appears inside the container. That in-container path is the one to hand to the server, either as the variable's value in `.env` or as the value of the setting that names the file. A variable must also be named in the `environment:` list of the `cma-server` service. Finish with `docker compose up -d`, since a restart doesn't reread `.env`.